A marketing agency keeps running out of purchased Claude Enterprise (claude.ai) seats because freelancers stay on the member list after their contracts end. The developer of its contract-tracking app wants access to end automatically on the final day.

The Claude Enterprise Admin API removes a member with `DELETE /v1/organizations/users/{user_id}`. Any purchased seat that person occupied goes back to the organization's pool, ready for the next hire. The call requires an Enterprise Admin API key with the `write:members` scope.

Using the Python SDK with that key in `ANTHROPIC_API_KEY`:

```python
client = anthropic.Anthropic()

removed_user = client.organization.users.remove("user_01AbCdEfGhIjKlMnOpQrSt")

print(f"id: {removed_user.id}")
```

The response confirms which member was removed:

```json
{
  "type": "user_deleted",
  "id": "user_01AbCdEfGhIjKlMnOpQrSt"
}
```

This works for members without an administrative role, in organizations where SCIM does not manage membership.